`code_verifier` and `code_challenge` are the two values at the core of PKCE (Proof Key for Code Exchange), an OAuth 2.0 security extension, as the OAuth skill of the Zoom plugin in anthropics/knowledge-work-plugins describes it. The `code_verifier` is a random string of 43 to 128 characters that the app generates and keeps secret. The `code_challenge` is derived from it as `SHA256(code_verifier)`, and this hash is the value the app sends to Zoom.